# How to Debug Error 3712, "Signature is invalid", in the Zoom Meeting SDK for Web

Error 3712 means that verification of the join signature failed. These steps come from the error-code reference in the Zoom plugin in Anthropic's knowledge-work-plugins repository.

**Confirm the code first.** In Client View, the form of the SDK that uses the `ZoomMtg` object, a failed join reaches the `error` callback passed to `ZoomMtg.join`. Switch on the numeric `err.errorCode` and read `err.errorMessage` for the text.

```javascript
ZoomMtg.join({
  // ... options
  success: (res) => {
    console.log('Joined successfully');
  },
  error: (err) => {
    switch (err.errorCode) {
      case 3004:
        alert('Incorrect meeting password');
        break;
      case 3712:
        console.error('Signature invalid - check SDK secret');
        break;
      case 4012:
        console.error('OBF token required for external meetings');
        break;
      default:
        console.error(`Error ${err.errorCode}: ${err.errorMessage}`);
    }
  }
});
```

**Then work through four steps.**

1. Verify the SDK Key and SDK Secret in the Zoom Marketplace. A secret that doesn't match the key is one common cause of 3712.
2. Check the signature generation code. The algorithm must be HS256, and a signature generated with another algorithm fails. A missing or incorrect `appKey` field in the signature also causes the error.
3. Make sure the server's time is accurate by syncing it with NTP. Clock skew between your server and Zoom is the remaining common cause.
4. Test with Zoom's official auth-endpoint-sample at github.com/zoom/meetingsdk-auth-endpoint-sample.

If the callback reports 3004 instead, the meeting password is wrong. A 4012 points to a missing OBF token, the token that authorizes a join to an external meeting.